**Q: Where do I see who I've invited to a Claude artifact, and how do I kick someone out?**

Open the artifact's Share menu in Claude on the web or Claude Desktop, since sharing settings can't be changed in Claude for iOS or Android. On Team and Enterprise plans, people you invited by email (a beta feature) appear under Guests. On Pro, Max, and Ultra plans, they're usually listed right after you. Invitations nobody has accepted yet sit under Pending invites, and pointing at one, or moving to it with the keyboard, shows when it expires. The same menu lets you change a person's access or remove them. Removal takes away their access right away.